**Migration note: taking an agent definition from the Claude API to Amazon Bedrock**

Claude Managed Agents uses permission policies to govern tool calls. Under `auto` the server allows, denies, or asks you about a call. Under `always_ask` each call waits for your approval, and under `always_allow` calls run unchecked. An agent definition that leaves policies unset can behave differently after a move to Amazon Bedrock.

**What stays the same**

- Availability. Permission policies are in beta for all models on the Claude API, Claude Platform on AWS, and Claude Models on Google Cloud (Anthropic managed). Amazon Bedrock also offers them in beta for all models.
- Activation. The feature is always on in the Managed Agents API.
- The required beta header, `managed-agents-2026-04-01`. Beta headers are how Claude Platform exposes experimental features and new model capabilities ahead of their arrival in the standard API.

**What changes**

| Toolset sent with no policy | Claude API default | Amazon Bedrock default |
| --- | --- | --- |
| Agent toolset | `always_allow` | `auto`, or `always_ask` where `auto` isn't available |
| MCP toolset | `always_ask` | `auto`, or `always_ask` where `auto` isn't available |

The agent toolset row matters most for a client that has never handled approvals. On the Claude API those calls ran without a check. On Amazon Bedrock they can evaluate to `ask`, either under `auto` when the server reaches no determination or under the `always_ask` fallback, and the client then has to answer with a `user.tool_confirmation` event.

Claude Platform on AWS and Amazon Bedrock are separate platforms, and the right-hand column describes Amazon Bedrock.